**Computer toolset images aren't resized by the SDK**

The computer toolset in the Claude Python and TypeScript SDKs (beta) returns images to Claude from tools such as `screenshot` and `zoom`. The SDK doesn't resize those images. The Claude API rejects any image that is over the model's limits, so the code you supply has to produce images that already fit within the limits of the model in the request.